**Seeing which plugins a synchronization would skip**

To learn which plugins in a zipped marketplace would be left out of claude.ai, and why, a Claude Enterprise organization reads three fields per skipped plugin. `name` is the plugin's name as declared in `marketplace.json`, `error` explains the reason, and `error_code` identifies that reason in stable form, for example:

```json
"error_code": "marketplace_sync_plugin_missing_manifest"
```

These entries make up the `plugin_errors` array in the report from Validate Plugin Marketplace Archive, `POST /v1/organizations/plugin_marketplaces/validate_archive` in the Claude API. Claude Platform (Claude Console) organizations and organizations with HIPAA readiness enabled have no access to it.